**Advice column: "Can my Claude API wrapper expose thinking as one switch?"**

*I maintain an internal helper library that our teams use to call the Claude API, with and without tools. I would like a single on/off option for thinking that fills in the `thinking` field and hides everything else. Is that enough?*

A single switch hides three things that your callers will run into.

The first is the model. The `thinking` field is where a request configures thinking, yet the effect of a value is defined separately for each model. Your library may send one value everywhere and still get different handling from two Claude models. Have the helper take the model into account when it picks or checks a value.

The second is the rest of the configuration. Setting the field is one part of it. Display defaults are another part, and so are the limits that apply when thinking is on. A caller who never sees either has no way to plan around them, so describe both in your library's own notes.

The third concerns your teams that use tools. In a tool loop, where the application runs a tool that Claude asked for and calls the API again with the result, thinking brings rules on four points:

- which blocks must go back to the API,
- changes during a turn,
- tool choice,
- where thinking appears.

No request option can satisfy these alone, because they concern what the loop does from one call to the next. If your library owns the loop, build the four rules into it. If callers own the loop, tell them that turning thinking on makes those rules their responsibility.